**How to rename or delete chats on claude.ai**

These steps are for the web version of Claude (claude.ai) on consumer plans such as Claude Free and Claude Pro. Renaming and deleting are available whenever you want them, and the Claude apps for iOS and Android offer both actions too.

*One conversation*

1. Locate the conversation in the left sidebar. For your full chat history, open recent chats at claude.ai/recents.
2. Hover over the conversation and click the "⋮" button on its right side.
3. Choose "Rename" or "Delete."
4. For a deletion, click "Delete" a second time in the confirmation prompt.

*Several conversations together*

1. Go to your recent chats. Select the "Chats" tab in your library, or set Type to "Chats" (on Recents if you see tabs). This keeps "Select all" from picking up artifacts along with your chats.
2. Hover over a conversation you want to remove and click "⋮" on the right.
3. Click "Select."
4. Tick the checkbox on the left of each additional conversation, or click "Select all" at the top.
5. Click "Delete," then click "Delete" again to confirm.

Step 3 depends on the layout you see. When "Select" is missing, click the filter icon first. In a library with a Chats tab, hover over a chat, click "···" and then "Select." In a library that has tabs but no Chats tab, hover over a chat in Recents and select its checkbox.